Three requests land on a product manager's desk in one week. Sales wants last quarter's stored call recordings turned into text, support wants transcripts while meetings are still running, and a third team wants a bot that joins a meeting and records it for transcription afterward. He assumes one Zoom service covers all three.

The Scribe runbook in the partner-built Zoom plugin for Claude sends them down different paths. File-based or storage-based transcription stays on `scribe`, so the stored recordings belong there. A live meeting media stream, or live transcription without a bot, should use `rtms` instead, which fits the support request. For a meeting bot that joins and records before transcription, the runbook says to chain Meeting SDK Linux first. Confirming the right product is the runbook's first step, ahead of credentials and mode selection.